Helen administers software for a mid-sized logistics firm and is writing an internal FAQ. Staff use Claude for Work, and two developers call the Anthropic API. To answer "what happens when data is deleted?", she plans to paste in the rule she knows from her personal Claude Pro account: gone from history immediately, gone from the back-end within 30 days.

That rule should not be copied over. It comes from Anthropic's guidance for consumer products such as Claude Free, Pro and Max, including Claude Code used from accounts on those plans. Claude for Work and the Anthropic API are commercial products, and Anthropic documents their data deletion separately. Helen's FAQ should draw on that commercial guidance for both her staff and her developers.